**Amazon S3 as a location for skills and session files**

Amazon S3 can store an agent's skill folders, and a new session can name files and folders in Amazon S3 buckets, in Claude Managed Agents on Amazon Bedrock (beta). One condition applies to both uses: the session must run on Amazon Bedrock AgentCore Runtime, the service that runs built-in tools in your AWS account. Without AgentCore Runtime, skills and files are kept in the sandbox. Amazon Bedrock provides no prebuilt skills, so the skills in either location are ones that you supply.